Halfway through loading vendor addresses, a treasury assistant worries that one bad row will cancel the rest and leave him guessing where it stopped.

The tres-import-contacts skill, from the TRES Finance plugin for Claude Code, is written to keep going. Each contact is imported through mutations, the GraphQL calls that set a name or tags on an address. When a mutation fails for a specific address, the skill tells Claude to log the error and continue with the next row instead of stopping the whole import. Every failure is collected along the way for the final summary.

If the fortieth row of his file is rejected, the forty-first and all later rows are still sent. Once all mutations complete, the rejected address appears in the summary together with its error message, so he can see which row failed.